A treasury analyst holds a euro-denominated bond whose maturity falls between two points on the rate curve. He wants to measure how far its yield sits from the risk-free level and is unsure which curve point to use.

The LSEG Financial Analytics Plugin's `/analyze-bond-rv` command handles this by interpolation. Its third step tells Claude to call `interest_rate_curve` in two stages, first to list and then to calculate, so that it obtains the risk-free yield curve for the bond's currency. For his bond that means the euro curve. Claude then interpolates the curve at the bond's own maturity and uses that value to compute the G-spread, the bond's spread over the risk-free curve. The G-spread is carried into the following step, where it is compared with a credit spread curve.